**Four tags in the Zoom Team Chat API: Invitations, Legal Hold, Reports and Shared Spaces**

The partner-built Zoom plugin in the GitHub repository anthropics/knowledge-work-plugins is a Claude plugin for planning, building and debugging Zoom integrations. Its `rest-api` skill includes a Team Chat reference, an endpoint inventory that says it mirrors the official Zoom API Hub OpenAPI document. The inventory groups operations under tags, which are named categories of related endpoints. Each operation has an HTTP method, a path and an operation ID. The base URL is `https://api.zoom.us/v2`.

The Invitations tag holds a single operation. `POST /chat/users/{userId}/invitations` sends a new contact invitation, and its operation ID is `sendNewContactInvitation`.

Reports has two operations, and both use GET under the `/report/chat` path. `GET /report/chat/sessions` (`reportChatSessions`) gets chat sessions reports. Adding a session ID gives `GET /report/chat/sessions/{sessionId}` (`reportChatMessages`), which gets chat message reports.

Legal Hold is larger. According to the plugin's reference, it has six operations, and every one of them sits under `/chat/legalhold/matters`. They list, add, update and delete legal hold matters, and they list and download the files that belong to a matter.

Shared Spaces is the largest of these four, with 13 operations under `/chat/spaces`. Those operations act on the spaces themselves and on a space's admins, channels, members and owner.

| Tag | Operations | Path |
|---|---|---|
| Invitations | 1 | `/chat/users/{userId}/invitations` |
| Reports | 2 | under `/report/chat` |
| Legal Hold | 6 | under `/chat/legalhold/matters` |
| Shared Spaces | 13 | under `/chat/spaces` |

The reference notes that scope names are defined per operation, so the exact scopes should be checked on the API Hub operation page before implementation.